Telemetry from a Claude Code cloud session can fail to arrive even when every variable is correct, because the export leaves through the same network as the rest of the session and is subject to the environment's network access level. Server-managed settings offer no way to open a domain for it. The fix, when the level blocks the collector, is to add the domain of the host in `OTEL_EXPORTER_OTLP_ENDPOINT` to the cloud environment's network allowlist and then start a new session.